`find_standard_statement` is the Learning Commons Knowledge Graph tool that the `k12-lesson-plan-creation` skill (GitHub repository anthropics/k12-teacher-skills) uses to resolve an academic standard, whatever the subject. The skill has Claude pass two context parameters when their values are known: `academicSubject`, and `jurisdiction`, which is the U.S. state. A different tool in the same graph, `find_curriculum_lessons`, is ruled out for this job: the skill says never to call it to locate a standard.